`2024-01-15T10:30:00Z` is the example of a correctly written timestamp for instrument data converted to the Allotrope Simple Model (ASM). It appears in the field classification guide of the Bio-Research plugin's instrument-data-to-allotrope skill. Timestamps end up in various ASM documents, such as `measurement-document` or `analysis-sequence-document`, but the guide gives one formatting rule for them, which is to use ISO 8601.